`text_editor_20250124` is the text editor tool version that Anthropic released for the Claude API on February 24, 2025, alongside the bash tool version `bash_20250124`. Each had the same functionality as the version it followed. The purpose of the release was to decouple both tools from the computer use system prompt, which made them independent of computer use. Neither of the two needed a beta header.